**Q: I assumed Claude Tag was cut down to basic question answering once you put it in a private channel. Do we lose features?**

No. In a private channel, Claude Tag does the same channel work that it does in a public one, limited to the channel's members. You still get threads that anyone in the group can correct or continue. Claude still draws on that channel's history and its connected tools. Untagged replies, where Claude answers without an @Claude mention, work there too, and so do routines. What changes is the audience: only members can have Claude read or act in the channel, only members see its replies, and what it learns stays in that channel's notes.